**We've been using Claude for a while, mostly asking it questions. Does Anthropic offer any framework for judging how far along a company is with Claude Cowork?**

It does. Anthropic's guide to deploying Claude Cowork across the enterprise, announced on April 29, 2026, includes a maturity model for Claude Cowork adoption. The model has five levels. It begins at chat Q&A, meaning that people ask a question and get an answer, which resembles the usage you describe. It ends at department-wide plugins. Plugins are one of the features, together with skills and commands, that Anthropic says make Claude more capable and more customizable to a work environment.